**Is allowlisting MCP tools by their name prefix good enough?**

*My Claude Code PreToolUse hook trusts any tool whose name starts with `mcp__` plus our server's name. I assumed that's the standard way to do it.*

Change that check. A PreToolUse hook, which inspects a tool call before it is processed, should not base trust on the `mcp__<server>__` tool-name prefix, and it shouldn't use `mcp_server.name` for that purpose either. Use `mcp_server.source`, the value that says where the server's definition came from, such as `plugin`, `sdk`, `user`, or `project`.

Those four aren't the only values. `McpServerProvenance` in the Agent SDK reference lists every `source` value and explains how to treat one your hook doesn't recognize. The `mcp_server` object appears in the input only for MCP tools and needs Claude Code v2.1.274 or later.